**Which federation rules an OAuth token can disable for a workspace**

Two values of a federation rule's `oauth_scope` field, `workspace:developer` and `workspace:inference`, mark rules that can be managed with an OAuth token. An administrator dealing with a rule that has a different scope may have to use a Console session. This constraint applies when disabling a workload identity federation rule for a workspace through the Claude API's Remove Federation Rule Workspace endpoint, where the calling token itself needs the `org:admin` scope.